**Q: Reviewing a teammate's PR that drops an `anthropic_workspace_service_account` and an `anthropic_telemetry_destination`. I figure both simply vanish. Right?**

That holds for one of them unconditionally. The Anthropic Terraform provider deletes the OpenTelemetry destination when `anthropic_telemetry_destination` is destroyed.

For `anthropic_workspace_service_account`, the result depends on which workspace is involved. In most workspaces, destroying it removes the service account from the workspace. In your organization's default workspace, the destroy does less: it only sets the account's role back to `workspace_user`, and the account is not removed.

So ask your teammate which workspace the resource points at before approving. Also note that some resources have deletion protection on by default, and a destroy of a protected resource stops with an error.